Picture a driver with no `read_console` implementation and settings that turn `read_console` on. Under the beta browser toolset in Anthropic's Python and TypeScript SDKs, that mismatch is treated as a configuration error. The same holds for any member (browser operation) that `configs` enables and the class doesn't implement. The rule is lifted only when the driver class overrides `execute`.